**On Google Cloud (Anthropic managed), where do my project and workspace go when I list Claude skills? I assumed they'd be headers.**

Both go in the URL path, ahead of `/invoke/v1/skills`. The location segment is `global`, and the bearer token is an access token printed by gcloud. This is the call to the beta List Skills endpoint:

```bash
curl https://claude.googleapis.com/v1/projects/$ANTHROPIC_GOOGLE_CLOUD_PROJECT/locations/global/workspaces/$ANTHROPIC_GOOGLE_CLOUD_WORKSPACE_ID/invoke/v1/skills \
    -H 'anthropic-version: 2026-10-21' \
    -H "Authorization: Bearer $(gcloud auth application-default print-access-token)"
```

Set `ANTHROPIC_GOOGLE_CLOUD_PROJECT` and `ANTHROPIC_GOOGLE_CLOUD_WORKSPACE_ID` before running it. The shell executes `gcloud auth application-default print-access-token` and inserts the output into the `Authorization` header. The only other header sent is `anthropic-version: 2026-10-21`.